**The "sent unchanged" rule for kept messages**

A kept message is one sent after a Claude API compaction block, and it has to match your history exactly. On models with preserved thinking, such as `claude-opus-5-5`, the conditions for kept thinking break if you edit a kept message, send summarized messages again, skip a message between the last summarized one and the first kept one, or add a message in that gap. The rule applies to compaction in beta under the header `compact-2026-09-04`.